**Spend caps and usage tiers for organizations that receive Claude plan API credits**

Claude Max, Ultra, and Team plans include monthly credits for the Claude API, delivered to a linked Claude Console organization. These credits pay for usage, but Claude Platform rate limits and spend limits keep working as they otherwise would.

The monthly spend cap limits what an organization can spend in a month. Usage funded by included credits counts toward that cap. Two separate clocks are also involved: the spend cap resets on the first of each calendar month, while included credits refresh on the plan's billing cycle, or monthly for annual plans. Consider a Max subscriber whose billing cycle begins on the 18th. The organization's cap resets on the 1st, and its $100 USD credit arrives shortly after the plan payment around the 18th is processed.

Linking does set a floor on the organization's usage tier, its level in the platform's rate limit and spend limit system. Any organization linked to an eligible plan moves up to at least the Start tier. Where the monthly credits are over $200 USD, the floor is the Build tier. An Ultra plan, at exactly $200 USD, therefore qualifies for the Start floor, whereas a Team plan pooling $260 USD a month qualifies for Build.

That floor is the only tier effect. Claiming the credits changes the usage tier in no other way, and included credits do not count toward advancing to a higher tier.